**Merchant agent built-in presentation components (anthropics/commerce-agents)**

`merchant_agent/enrichment.py`, located under `merchant-agent/core/merchant_agent/` in the anthropics/commerce-agents reference repo, is where the merchant agent's built-in presentation components are defined. Each component is a tool that the model calls to have the host render a piece of UI, with the server joining in the facts. The merchant role has four:

```text
present_metrics
present_digest
present_change_preview
present_suggestions
```

`present_suggestions` also appears among the shopping agent's built-ins.